# Configuration review: a Cowork rollout plan for Claude for Government

A draft plan for deploying Claude Desktop on Claude for Government makes four claims. Cowork is the mode for longer tasks with a local folder, and it runs shell commands and model-written code in a local virtual machine.

**Draft: "Our endpoint agent on each laptop will monitor Cowork's commands."**
Incorrect. Endpoint security software on the device has no view of processes inside the virtual machine. The machine's traffic does exit from the device's own IP address. For a sensor inside the virtual machine, use the beta option to run an approved vendor's endpoint detection and response (EDR) sensor there, on Claude Desktop 6.6395.1 or later for macOS and Windows.

**Draft: "Set `coworkEDRIntegration` to the vendor's ID."**
The values are mixed up. `coworkEDRIntegration` takes the path of the vendor's package on the device, and `coworkEDRIntegrationVendor` takes the vendor's ID. Both go beside `bootstrapUrl`, in the computer-level macOS profile or the machine-wide Windows policy.

**Draft: "Allowed network hosts will contain the sensor's traffic."**
It won't. **Allowed network hosts** doesn't limit that traffic, and the sensor can send prompts, files, and Claude's responses to the EDR vendor. The plan should state this.

**Draft: "Allowed workspace folders only filters the folder picker."**
The setting, on the Config page, reaches further. Claude Desktop also refuses unlisted folders in requests Claude makes during a session and in Claude's file tools. Note the other side as well: in Cowork, Claude's file tools may read and write in the listed folders.